**When the user says no to a server's LLM request**

A person reviewing a server's request for a model completion in an MCP application may refuse it. After that refusal, the client has no obligation to repeat the initial call carrying an error message, since the server is not standing by for an answer. The Model Context Protocol's Sampling feature works this way because it follows the `InputRequiredResult` pattern. Sampling has been deprecated since protocol version `2026-07-28`, although it stays in the specification for at least twelve months after that revision's release before it becomes eligible for removal.